Ahmed, a procurement officer, has installed every Microsoft 365 update offered for Outlook on his Windows PC, yet Claude still cannot read the supplier quote attached to an email, search his mailbox, or revise his open reply.

The outdated piece may be a different component. Outlook on Windows shows add-ins, including Claude for Outlook, in the Microsoft Edge WebView2 Runtime. At version 137 or earlier of that runtime, searching, reading attachments, and changing an open draft may not work.

Updating Outlook does not settle this, because the runtime updates separately from Outlook and Microsoft 365 updates. It updates itself by default, so an out-of-date copy suggests that Ahmed's organization may manage its updates. He should ask his IT administrator to update the WebView2 Runtime to the latest version and then restart Outlook. Microsoft publishes guidance at https://learn.microsoft.com/en-us/deployoffice/webview2-install.